A freelance translator connects a Telegram bot to her Claude Code session so she can send it notes from her phone. Then she wonders what stops a stranger who guesses the bot's handle from talking to her assistant too.

The concern is real. A Telegram bot is publicly addressable: anyone who finds its username can send it a direct message. The Telegram plugin for Claude Code, in the anthropics/claude-plugins-official repository, runs an MCP server that forwards messages to the session, so without a gate a stranger's text would flow straight into it. The plugin therefore has an access model that decides who gets through. By default, an unknown sender receives a pairing code and the message is dropped. The translator can review the current rules from her session:

```
/telegram:access
```